A sales-call summarization product signs clients often, and an admin clicks through a web page to flag each one. The backend developer wants this automated, and she already maintains code that marks clients for zero data retention (ZDR).

That code shows what to send. On Claude Platform, marking a user profile as eligible for Enterprise Frontier Safeguards (EFS) through the API uses the same request as for ZDR. A user profile is the record that stands for one customer.

For a client whose eligibility is established, her flow is short. If the client has no user profile, she creates one and then marks it, or does both in a single request. If a profile exists, she only marks it. She stores the user profile ID with the client's record.